**Q: A GitHub GraphQL query returns 403 from my Claude Code cloud session. Did I botch the query?**

Check the text that comes with the status code. If the `403` includes `GitHub GraphQL is not available from Claude Code sessions`, the message relates to the GitHub proxy, and it means that GitHub GraphQL can't be used from the session. The restriction is on GraphQL access itself, so the message isn't pointing at a mistake in how your query is written.

This message is specific to cloud sessions. Don't confuse it with another cloud session `403`, the one marked `x-deny-reason: host_not_allowed`, which Claude Code classes as a network error.